Sometimes a client's name cannot be matched on any platform, since nothing is connected or nothing turns up. An alternative-investments brief from Anthropic's Claude for Financial Advisors plugin then says that the name and the grain, meaning the level of entity such as a household or a single account, are as supplied by the advisor. Claude is not to verify the name up front with its own call to a platform's tools, because that call counts as a read and reads get dispatched. Both rules belong to the alts-brief skill.